A web developer contributing to the Anthropic SDK for PHP needs to forward the part of a URL after the question mark. Her habit is to split it into an array with a built-in function and rebuild it afterwards.

REVIEW.md in anthropics/anthropic-sdk-php warns against this. A new `parse_str()` or `http_build_query()` call on a query string that the SDK passes on is reported as Important. The reasons are specific. PHP's `parse_str()` renames keys such as `page.token`, so the key that comes out is not the one that went in. Both `parse_str()` and `http_build_query()` also change how arrays and values are encoded. Either function alone triggers the rule, so her patch should use neither on a query string the SDK forwards.